# Questions about catching up on overdue reconciliations with Claude Cowork

A bookkeeper with several unreconciled months of bank statements might raise these questions before handing the backlog to Cowork.

**Where can I use Cowork?**
Cowork is a workspace in Claude that you can use in the Claude Desktop app. Web and mobile access comes through remote sessions, and you should confirm that your plan includes them.

**Must I finish January before February can start?**
No. When the job spans several months, Claude can coordinate parallel workstreams, which means it can be analyzing one month's transactions while also working on the next.

**How do I get the results saved where I keep my books?**
Choose the destination first. If you point Cowork to the folder meant for the final journal entries before starting, Claude can write the reconciliation output directly there. Journal entries are the bookkeeping entries Claude prepares to correct the discrepancies it finds.

**Can I do something else while the backlog is processed?**
Yes. The sidebar lets you open a new session for other work while the reconciliation continues. When the running task needs you, a grey dot shows up in the sidebar.

**How do the corrections reach my accounting system?**
Review the journal entries first. When they look right, ask Claude to export them as a CSV file, then import that file into your accounting system. A short prompt is enough:

> These entries look correct. Please export them as a CSV file I can import.